An immunologist needs more than a protein that attaches to her receptor. She needs one that gets in the way of the receptor's natural ligand, and she asks which designs are likely to do that. Check A5 of Anthropic's binder-gauntlet skill, the function/epitope test by superposition, addresses the question geometrically.

The complex of the target with its natural partner is superposed onto each predicted design complex. Two things are then reported: steric clash between the design and the partner, and the fraction of the partner's footprint, its contact area on the target, that the design covers. These lead to a call of "predicted blocker: yes/no" for each design.

The two measures do not carry equal weight. According to the skill, footprint overlap alone is weaker evidence than clash, so a design that covers part of the ligand's site without colliding with it has the weaker case.